**Briefing: Descript's session on agent evals at Code w/ Claude 2026**

Yikai Zhu and Ajay Arasanipalai of Descript presented "Evals for subjective, stateful agents" at Code w/ Claude 2026, Anthropic's developer conference. The session took place in San Francisco on May 7, 2026, and ran for half an hour, from 11:30AM to 12:00PM.

*What the team built.* An eval, short for evaluation, is a test of how well a model or agent performs. According to the session description, the team built an eval system from real user projects. The description calls the system rubric-driven, meaning that a set of criteria guides the assessment, and replayable, meaning that it can be run again.

*What it reports.* The description lists five kinds of signal that the system gives:

- quality
- cost
- latency
- errors
- tokens

These signals arrive in under 6 hours per model change, according to the same description.

*What it became.* The eval system did not stay in its first form. The session description says that it evolved into a development flywheel, a term for a cycle that builds on its own momentum, and that real user dissatisfaction signals power this flywheel. Real users therefore appear twice in the account: their projects were the material for the eval system, and their dissatisfaction signals drive the flywheel that followed.